Not every workspace can be attached with a safeguards bucket alone. Under Enterprise Frontier Safeguards, a beta feature, an administrator whose transcripts bucket was refused might remove `transcripts_storage` from the Admin API attach request and try again with just `safeguards_storage`. If that attempt is also turned down because transcripts storage is needed, the fix is either switching to a bucket capable of receiving Transcripts and Safety Cases or raising it with the Anthropic account team. The error that signals this situation is `transcripts_storage_required`.